**Meeting minutes: roadmap review for three Claude-based offerings**

*Purpose:* agree on what must happen before launch regarding Claude Platform user profiles, the records that let Anthropic distinguish each end customer's requests from the rest of our organization's traffic.

**Item 1: chat assistant with standard data retention.** Engineering confirmed that no zero data retention (ZDR) terms are needed to offer any model with standard data retention. User profiles for these customers are required if Anthropic has told us that our platform must use them. Nobody present knew of such a notice. *Action:* ask the Anthropic account team.

**Item 2: proposed ZDR tier of the assistant.** On certain models, terms must be in place before we offer end customers ZDR in promptable offerings, and customers who get ZDR from us on those models require user profiles. *Action:* ask the account team whether this applies to the models we offer and by what date profiles must be set up.

**Item 3: profile count.** Product asked for an estimate. It was deferred, because a platform that offers end customers ZDR on certain models, or Enterprise Frontier Safeguards, first classifies each offering, and the classification sets how many user profiles are needed. *Action:* classify before estimating.

**Item 4: automatic nightly summaries.** Here our end users, meaning the people outside our company who use the product, cannot direct or prompt the model. That case goes to the account team before we create any user profiles. *Action:* hold profile creation until they reply.

**Item 5: partner question.** A smaller partner without an account team asked whom to contact when unsure whether it needs profiles. The answer is Anthropic support.